**I'm scripting an automatic fix: whenever the log shows `something already exists at the memory store's path`, delete that path. Any danger?**

Yes, because the message has two causes on a self-hosted Managed Agents worker (beta). The directory may be a leftover from an earlier worker that was killed before its teardown, or another session on the same filesystem may be using that path right now. Your script has to check first whether a worker still runs a session that uses the path. If one does, leave the directory alone; that worker removes it when it finishes with the session. If none does, remove the directory named in the log line, knowing that any unsynced edits in it are lost.